Hours into a tabletop game campaign, an AI game master that rolls dice and looks up rules through tools returns nothing for players to read. The raw response holds a partial stretch of reasoning and no narration.

The conversation has hit the context window limit. The window, 1M or 200k tokens depending on the Claude model, holds the whole history plus the output being generated, and thinking tokens are part of that output. When a conversation that uses thinking and tools fills the window, Claude's output can be cut off during its thinking block, leaving no text response for the turn. The app should handle a reply with no text and keep the history from growing that far. Server-side compaction summarizes earlier parts of the conversation on the server; it is in beta for Claude 4.6 and later models and Claude Mythos Preview. Tool result clearing removes old tool results.